**New directory, same data**

Upgrading self-hosted Claude Managed Agents on Docker Compose means running the stack from a different Compose directory, yet the existing data has to remain reachable. The link is a record of the database name and volume names kept in `.env`, a file that moves to the new directory together with `compose.config.yaml`. The record is created just before that copy by a script from the new archive, `compose/keep-names.sh`.